"Read /data.csv and flag late shipments," says the instruction from a freight broker's Go service. The shipment table was uploaded earlier, yet nothing connects that upload to the session or to that path.

Claude Managed Agents (beta) makes an uploaded file available to a session by mounting it as a resource. In the Anthropic Go SDK, `client.Beta.Sessions.New` accepts a `Resources` slice. A file entry uses the `OfFile` variant, in which `FileID` is the ID returned by `client.Beta.Files.Upload` and `MountPath` names the path to mount it at.

```go
session, err := client.Beta.Sessions.New(ctx, anthropic.BetaSessionNewParams{
    Agent: anthropic.BetaSessionNewParamsAgentUnion{
        OfString: anthropic.String(agent.ID),
    },
    EnvironmentID: environment.ID,
    Resources: []anthropic.BetaSessionNewParamsResourceUnion{{
        OfFile: &anthropic.BetaManagedAgentsFileResourceParams{
            FileID:    file.ID,
            MountPath: anthropic.String("/data.csv"),
        },
    }},
})
if err != nil {
    panic(err)
}
```